Asking one question of every connected company tool and getting a daily or weekly roundup of activity are separate jobs, and Anthropic's Enterprise Search plugin gives each its own command. A single query across all connected sources goes through `/enterprise-search:search`, listed in the README as `/search`. The activity roundup comes from `/enterprise-search:digest`, listed as `/digest`. Those two make up the plugin's command set.

```
/enterprise-search:search decisions made in #product this week
/enterprise-search:digest --weekly
```